**Q: When an export is missing, I assume the morning pulse in Claude for Manufacturing just logs zeros for that day's numbers. Correct?**

No. The morning-plant-pulse skill never stores zero for data it didn't receive. It builds one day record for each production day, with every field filled in according to the contract in `shared/contracts/pulse-day-record.md`, and keys it `<site>_<YYYY-MM-DD>`. When an export is missing, the record is marked `data_complete: false`, the gap is named, and the record's metrics are null. In the dashboard's trend, which is computed from the stored day records, that day then appears as a gap and not as a zero.